**Q: How does tres-asc845-swap-reprice-skill pull swap legs out of TRES? Query, fields, page size?**

This skill in the TRES Finance plugin for Claude Code uses the TRES `subTransaction` query to fetch every subtransaction in scope, with these fields:

```graphql
{
  id
  amount
  balanceFactor
  timestamp
  fiatValue
  isManualFiatValue
  belongsTo { id name }
  asset { assetClass { symbol } }
  tx { id identifier classification { activity } }
  flowRule {
    ruleName
    integrationAccount { name value }
  }
}
```

Here `tx` is the parent transaction, with its classification activity, and `flowRule` carries the `integrationAccount`. The skill paginates in batches of 50 to avoid timeouts. It then saves the combined results to a JSON file, which becomes the input for the orchestrator script, `orchestrate_reprice.py`.